**Which Zoom OAuth flow fits what I'm building?**

*I have a few Zoom ideas: a nightly script for my own account, a SaaS product, and maybe a kiosk app. Do they all authenticate the same way?*

No, each maps to a different flow. The zoom-oauth skill in the partner-built Zoom plugin (GitHub repository anthropics/knowledge-work-plugins) lists four. Server-to-Server (S2S) OAuth is for backend automation on your own account, so your nightly script goes there. User OAuth is for SaaS apps that Zoom users authorize. Device Flow serves devices without browsers, such as your kiosk. The fourth, the Chatbot flow, is for Team Chat bots only. The skill says its guidance is based on Zoom OAuth API v2 (2024+).